A contract-review tool might send Claude the same long style guide and clause library on each Claude API call, and wait while all of it is read again. The lever for that wait is prompt caching, with the unchanging material moved to the front of the prompt. If a changing value sits above the cache breakpoint, the read is cold. A lower bill and a shorter wait don't always arrive together, either: when the prompt is short, caching can save a lot of money while the time saved stays too small to observe.